Check A5 of the binder-gauntlet skill, in Anthropic's anthropics/life-sciences repository, is a function/epitope test done by superposition. The complex of the target with its natural partner is superposed onto each predicted complex of a designed binder. Two quantities are reported: steric clash with the partner and the fraction of the partner's footprint that the design covers. Together they yield the call "predicted blocker: yes/no". The skill ranks the two kinds of evidence, stating that footprint overlap alone is weaker than clash.